If a call to change a service account's workspace role in the Claude API fails with HTTP 403, the response body can identify the failure more precisely. The place to look is `error.details.error_code`. For the beta endpoint Update Service Account Workspace Member, the specific code paired with 403 is `sandbox_egress_restricted`. Error handling should not stop there, since the general HTTP errors that apply to every method are possible as well.